**I own our Anthropic organization but have no admin rights in AWS. How much of linking an account can happen without our cloud admin?**

Not all of it. Linking a cloud account, which lets your organization's Anthropic programs apply where you use Claude, has three parts. The account's ID is entered in the Verification Portal, where organizations request Anthropic's programs. Next, an admin of the AWS account runs a short setup in your cloud. Finally, the portal checks the result. Only someone who administers the account can run that middle part, so schedule time with your admin. Setup begins with a step to check for reasons to wait, so go through that step first. The same three parts apply to a Google Cloud project or an Azure subscription.